When a Claude Code plugin's eval case scores lower than expected, you need to see which grader failed in which run and why. If an `llm` grader was involved, it also helps to see how the judge model voted and what excerpt it was looking at. All of this, covering every run and every grader, is in the `report.html` report that `claude plugin eval` generates when the suite finishes.